AI Fluency for Scientists (beta), a Claude Academy course, is written for working scientists in the life sciences. Its audience covers three kinds of researchers: those at the bench, those doing computational work and those doing clinical work. The course assumes no background in AI, so prior experience with AI tools is not a requirement for starting it.